A contractor named Tomás maintains a small app that drives the Claude Code CLI. His dropdown sends the label `Sonnet 5`, and Claude Code answers `Model "Sonnet5" is not a recognized model id. Did you mean 'claude-sonnet-5'?` He is puzzled that the name lost its space and wonders where the suggestion came from.

Claude Code repeats the display name without its space, and the hint at the end of the error names whichever alias or model ID matches most closely. Here that is `claude-sonnet-5`, which Tomás can send in place of the label.

Sometimes no alias or ID is near enough to suggest. The hint then reads `Run /model to see available models.` In a session started by the Desktop app, the no-match wording differs: `Switch to a different model.` Whichever hint appears, the switch was refused and the session keeps its current model.